Adding a new system to the claude-for-manufacturing plugin's consolidated dataset cannot introduce stray fields: anything the schema has no place for either arrives through a version bump or stays out. Join keys fill both halves of a pair such as `part_number` / `part_number_verbatim`, where the verbatim half holds the system's own identifier and the normalization ladder supplies the other. Each incoming row also needs the standard columns, `source_system` and `source_ref` among them. These three conditions in the dataset contract govern the mapping done by the `custom-connector` skill.